**Why the Summary tab is missing from an early eval report**

A report opened early in the `/claude-api hillclimb` workflow for a Claude-powered app may display Evals and Transcripts tabs but no Summary tab. This is expected in the full viewer when there is nothing to compare, which happens when the flow directory holds only `baseline/` or has no `_state.json` yet. Summary stays auto-hidden until a second variant is on disk. Taking such an early look right after the baseline run is supported, using either the full or the lite report builder.